The Intuit QuickBooks plugin for Claude can run financial reports, according to its Claude marketplace listing. The examples given are P&L (profit and loss), balance sheet, cash flow, and A/R and A/P aging, where A/R means accounts receivable and A/P means accounts payable. The listing introduces them with "reports like", so they are offered as examples.